The only always-on computer at a small architecture practice is the office PC that stores every project drawing. A partner wants to try a drawing-checklist agent there, reasoning that nothing outside the PC could reach it.

That PC is the wrong host for the Docker Compose stack of self-hosted Claude Managed Agents. Agent tools run in containers on the Docker host, so the machine should hold nothing that needs protecting. The stack is also meant for development, not production, and it serves plain HTTP.

The partner's reasoning about reach has an exception. By default, the stack publishes port 8400 only on the host's loopback address, `127.0.0.1`. Under some Docker Engine releases before 28.3.3, however, machines on the host's local network can reach that port too. A spare machine with the latest Docker Engine and no valuable files suits the trial.